A safety database of 1,500 or more patients is typical for a new chemical entity intended for chronic use, and two adequate and well-controlled Phase 3 trials is the typical count of pivotal trials. These two benchmarks for a new drug application (NDA) appear in the NDA research track of the clinical-trial-protocol skill, a Claude Code skill in Anthropic's anthropics/healthcare repository. They are the skill's own guidance, and its README notes that the protocols it produces are preliminary and not an official FDA determination.